`io.modelcontextprotocol/clientInfo` and `io.modelcontextprotocol/serverInfo` are `_meta` metadata fields in the Model Context Protocol (MCP) 2026-07-28 that give the name and version of the client and of the server. Both are self-reported by the sender and are not verified by the protocol. Their intended uses are display, logging and debugging. Implementations SHOULD NOT use them to change the behavior of the client or server, and SHOULD NOT rely on them for security decisions.